**`client.beta.environments.work.worker()` and the other places memory sync is set**

`client.beta.environments.work.worker()` is a Python SDK factory that accepts the memory sync options for a self-hosted Claude Managed Agents (beta) worker; the `EnvironmentWorker` constructor accepts them as well. There are two such options. The sync interval (`memory_sync_interval`) sets how often memory stores are reconciled, and delete propagation (`memory_sync_deletions`) sets whether local deletions reach the store. TypeScript code places the equivalents, `memorySyncIntervalMs` and `memorySyncDeletions`, in the worker's options object. Go code sets `MemorySyncInterval` and `MemorySyncDeletions` on `environments.EnvironmentWorkerOptions`.